**Minimum Claude Desktop version for Auto mode on Bedrock Mantle after the built-in check goes away?**

Version 19.9903.1 or later, on every device. Claude Code's built-in safety check, which reviews Auto mode actions when the model provider doesn't, ends on February 16, 2027, at 10 AM Pacific Time (18:00 UTC). Once it has ended, turns in Auto mode can fail on earlier Claude Desktop versions, so finish the rollout before then.

Order matters if you install Claude Code on SSH hosts yourself: update those hosts first. Updating is only one of the two preparation steps for Claude Desktop on 3P with Amazon Bedrock Mantle. The other is confirming that the provider reviews actions for each model that your users can select.